Months ago, a developer trying out Claude for a gardening-advice chatbot generated an Amazon Bedrock API key, a bearer token that allows calls without request signing. It still works, and the developer is tempted to ship the chatbot with it.

A token lasting this long is the long-term type, since short-term tokens end within 12 hours. A long-term bearer token stays valid until its expiration date, and one created with no such date never expires. It holds the permissions of the IAM user it belongs to, so anyone with the token acts with that user's rights.

AWS recommends long-term tokens only for exploration. That covered the early experiments, but not a released product. For the launch on Claude in Amazon Bedrock (`bedrock-mantle`), the recommended path is a Bedrock service role with AWS-managed keys, which provides the most secure long-lived access.